# Annotated listing: a per-user Claude call, and what changes when it streams

A language-tutoring app wants each Claude API span to show which learner triggered it. With OpenTelemetry tracing set up, the Anthropic Python SDK handles this through baggage, a set of key-value pairs sent in the W3C `baggage` header.

```python
from anthropic import Anthropic
from opentelemetry import baggage, context

client = Anthropic()

token = context.attach(baggage.set_baggage("user.id", "4f2a"))  # A
try:
    message = client.messages.create(  # B
        model="claude-opus-5-6",
        max_tokens=1024,
        messages=[{"role": "user", "content": "Quiz me on French verbs"}],
    )
finally:
    context.detach(token)  # C
```

**A.** The `user.id` entry is attached to the current context, and the returned token is saved. The value `4f2a` is opaque on purpose, because the API protects user privacy by dropping any `user.id` that includes an email address.

**B.** The request carries the baggage, provided that the W3C baggage propagator is registered, and the API sets `user.id` on its spans for this request. For an organization with a HIPAA or FERPA data-handling restriction with Anthropic, the API doesn't set it.

**C.** Placing `context.detach(token)` in `finally` removes the entry even if the call raises.

Suppose the app later streams its quizzes. The request's `anthropic.messages.create` span then stays open until the code reads the stream to the end or closes it, so a learner leaving mid-answer requires an explicit close. In content mode, where spans include prompts and responses, the response is recorded only if the stream is read with `messages.stream()`. Spans started in the read loop, such as one for rendering each chunk, land beside the SDK span as siblings. Wrapping both the call and the loop in one span of the app's own keeps them grouped with the request.